**Troubleshooting: early blockers when setting up EFS on Google Cloud**

These entries cover companies setting up Enterprise Frontier Safeguards (EFS, beta) to serve Claude models on Google Cloud (Google managed) to their own end customers.

**"We have no Terraform module."** The module for EFS buckets comes from your Anthropic account team, and it arrives after they approve you as an EFS platform. Link your projects, then request approval with your organization's name, the project number of each project that will call Claude with EFS, and whether you are using your own encryption key. You will also be asked to accept the EFS terms for customer use.

**"Our workstation is missing something."** Setup uses four tools: gcloud, the `ant` CLI, `jq`, and Terraform 1.9 or newer. The gcloud CLI must be signed in:

```bash
gcloud auth login
```

**"We run VPC Service Controls or domain-restricted sharing."** Both call for a conversation with your Anthropic account team ahead of setup.

**"We signed a Business Associate Agreement (BAA) with Anthropic."** Your organization cannot currently get EFS on this platform.

**"Our BAA is with the cloud provider, so can we send protected health information (PHI)?"** No. Traffic containing PHI must stay off EFS even with that agreement.

**"We linked a project to the wrong Anthropic organization."** You can't unlink a project yourself. For any further projects, look at which organization is active in the Verification Portal before you link.

**"Requests on our project are being refused during setup."** This can happen to a project that already serves production traffic, which is why EFS setup calls for a project without any.